**The agent keeps "fixing" the master templates**

A board-game publisher's rulebook agent consults a folder of master templates and occasionally rewrites one. The developer added a plea to the system prompt and restores the folder from backup when that fails. The setup is Claude Managed Agents (beta, header `managed-agents-2026-04-01`) with a self-hosted TypeScript worker.

A path setting fits better. `AgentToolContext`, the execution context that holds the working directory and path policy for tool calls, accepts `readOnlyRoots` (Python: `read_only_roots`; Go: `ReadOnlyRoots`). For any directory on this list, the `write` and `edit` tools refuse paths beneath it. Put the templates folder there, and those two tools will not modify it.

The protection has a clear boundary. It is a guardrail for the file tools only and not a sandbox, so it does not constrain `bash`. A shell command is not blocked by `readOnlyRoots`.